The Office add-in cache should not be cleared after a Microsoft 365 update on Windows opens Claude for M365 on empty storage, because clearing it deletes the earlier data. The update itself deletes nothing: earlier chat history and uploaded skills stay on the device in the folder Office used before. The add-in can't reach that folder, and support can't restore its contents into the add-in. An IT team can restore the earlier store on the affected PC instead.